`with_response()` is a method that you add to a call in the Anthropic Rust SDK (in beta) to receive the HTTP status and headers together with the body. On the value that it returns, `status()` gives the status, `headers()` gives the headers, and `into_body()` gives the body. For a Claude API message request, the reply text is then available through `text()`.

```rust
let response = client.messages().create(params).with_response().await?;
println!("{} {:?}", response.status(), response.headers());
println!("{}", response.into_body().text());
```